**Identical `Created_Time` values in Zoho CRM (Small Business plugin)**

`Created_Time` is the creation date on a Zoho CRM lead, and every open lead can carry the same value to the second. The file `crm-of-record.md` in Anthropic's Small Business plugin identifies this as a bulk-import stamp, which makes lead age computed from it meaningless. HubSpot's `createdate` and Shopify's `createdAt` set the same trap. Skills are told to check whether the timestamps are suspiciously identical before scoring anything on age.